Keeping an access token out of your terminal and logs while renewing it is the reason for the `> /dev/null` in this command:

```bash
ant auth print-credentials --access-token > /dev/null
```

It serves applications built on the Anthropic Ruby SDK that authenticate with the token from `ant auth login`. A token that is past expiry, or no more than 2 minutes from it, gets renewed and saved. Should the command warn that it couldn't renew the token, run `ant auth login` to sign in once more.